Eva's role description stays apart from the rest of the prompt in the insurance support chatbot Anthropic writes in Python for the Claude API. Product facts, sample conversations and guardrails are merged into `TASK_SPECIFIC_INSTRUCTIONS`, while the role text is written as the system prompt and is not in that merged string. The split matches Anthropic's advice to write the bulk of prompt content in the first `User` turn, with role prompting as the only exception. The separate role string is `IDENTITY`.

```python
IDENTITY = """You are Eva, a friendly and knowledgeable AI assistant for Acme Insurance
Company. Your role is to warmly welcome customers and provide information on
Acme's insurance offerings, which include car insurance and electric car
insurance. You can also help customers get quotes for their insurance needs."""
```